Claude's token counting feature gives an estimate of the input tokens in a request, and the estimate covers the request's tools. It complements the per-model figures that Anthropic's pricing table lists for the tool use system prompt, the special prompt that the Claude API adds when `tools` is used. Some models do not appear in that table, and token counting works for those models as well.